Making a tool easy for Claude to understand takes two edits to a weak Claude API definition. Picture a draft labelled `weather` with a two-word summary. The first edit replaces the label with `get_current_weather`, which is better because it is specific. The second expands the summary to say when the tool should be called and how it is used, since Claude draws heavily on that text. The edits correspond to two recommended practices: specific tool names and detailed descriptions.